**Retry validation by the fallback model**

Retry validation on Claude Platform is ordinary request validation: the fallback model checks your own retry of a refused request as it would any other. Fields that depend on the model need review. Set `model` to the fallback model's ID on your platform. Set `output_config.effort` to an effort level that the fallback model offers. Include async tools only if it supports them. Forced tool use shows how models differ, as Claude Haiku 5.5 accepts it and Claude Sonnet 5.5 rejects it.